**Our connector export is missing everything from our second linked organization, though the Compliance Access Key covers the parent. Bug?**

That's the intended behavior. Each Plugins API or Connectors API read covers one organization, and a key that covers the parent reads the linked organization it was created in by default. To read another linked organization, pass the `organization_id` query parameter with its UUID or its `org_`-prefixed ID, one call per organization:

```http
GET /v1/organizations/connectors?organization_id=91012d09-e48b-438e-a489-1bebfd8fa6f9
anthropic-beta: ce-connectors-2026-09-16
```

The key needs `read:compliance_org_data`, with the Compliance API on. The Connectors API is in beta for Claude Enterprise organizations and unavailable where HIPAA readiness is enabled.